Last season's price catalogue was attached by mistake to a garden centre's Claude agent run, and the developer needs a "remove attachment" button. His first draft passes the session's ID as the leading argument, copying the shape of the call that attached the file.

Detaching works the other way round. In Claude Managed Agents (beta) with the Anthropic Java SDK, `delete` takes the resource ID first, and the session ID travels inside `ResourceDeleteParams`:

```java
import com.anthropic.models.beta.sessions.resources.ResourceDeleteParams;

client.beta().sessions().resources().delete(resource.id(), ResourceDeleteParams.builder()
    .sessionId(session.id())
    .build());
```

Here `resource` is the object that `client.beta().sessions().resources().add(...)` returned when the catalogue was attached, and its ID starts with `sesrsc_`. `ResourceDeleteParams` is imported from `com.anthropic.models.beta.sessions.resources`.